A third-year associate has wrapped up one commercial dispute and picked up another. He would rather not repeat the whole setup interview for Claude's litigation-legal plugin. Its cold-start-interview skill, from Anthropic's claude-for-legal repository, lists four ways to change or reuse the practice profile, the text file holding his setup answers. He can edit that file directly for a quick change, or run one of three commands:

```
/litigation-legal:cold-start-interview --redo
/litigation-legal:cold-start-interview --new-matter
/litigation-legal:cold-start-interview --check-integrations
```

The first runs a full re-interview. The second reuses the profile on a new matter and is meant for firm-associate and solo users, so it fits his case. The third re-checks which tools are connected, without touching his other answers.